The review-issue command in anthropics/claude-cookbooks has Claude recommend GitHub labels in Step 5, choosing by issue type from seven options:

- `bug`: bug reports
- `enhancement`: feature requests or proposals
- `question`: questions
- `documentation`: docs improvements
- `duplicate`: already exists
- `wontfix`: won't be addressed
- `good first issue`: simple fixes for new contributors

At this step the labels are suggestions, and the user is asked later whether to add them.